**What steps does /vendor-check go through?**

The vendor-check skill in Anthropic's Legal Productivity Plugin sets out a workflow of six steps. First, Claude is told to identify the vendor from the name the user gives. Second, it is to search the connected systems for that vendor. Step three compiles the status of each agreement found, and step four is a gap analysis that identifies which agreements exist and which might be missing. In the fifth step the findings are put into a consolidated report. The sixth step handles missing sources, covering what to say when key systems are not connected via MCP, so that the user knows how complete the report is.